A computer tool declaration that works for Claude Sonnet 5.5 on Amazon Bedrock can fail on Google Cloud or the Claude API. Bedrock continues to take the earlier tool, while the other two platforms respond with a 400 reading `'claude-sonnet-5-5' does not support tool types: computer_20251124.` On those two platforms, swap the `computer_20251124` entry for `computer_toolset_20260801`:

```json
{"tools": [{"type": "computer_toolset_20260801"}]}
```